**`CLAUDE_CODE_SCROLL_SPEED`**

`CLAUDE_CODE_SCROLL_SPEED` is an environment variable that multiplies the base distance the mouse wheel scrolls in Claude Code's fullscreen rendering, a research preview.

```bash
export CLAUDE_CODE_SCROLL_SPEED=3
```

The value `3` matches the default in `vim` and similar applications. Any positive number up to 20 is accepted. Fractions below 1, such as `0.25`, slow accelerated trackpad and wheel scrolling in terminals that already amplify wheel events. The JetBrains IDE terminal is the exception, because Claude Code ignores the variable there.